**How should I read the `thinking` block in a Claude Models API response? There seem to be several `supported` flags.**

The block has two layers. `capabilities.thinking.supported` is the overall flag for thinking, and under `types` each thinking type carries a flag of its own. This is the entry for `claude-opus-4-8` (Claude Opus 4.8):

```json
"thinking": {"supported": true, "types": {"enabled": {"supported": false}, "adaptive": {"supported": true}}}
```

Claude Opus 4.8 therefore supports thinking of the `adaptive` type and does not support the `enabled` type. An overall `true` doesn't cover every type, so check the one that you plan to use. In the Python SDK, that path for adaptive thinking is `m.capabilities.thinking.types.adaptive.supported`, once you've confirmed that `m.capabilities` isn't `None`.